# Where MCP Apps Came From: MCP-UI and the Apps SDK

MCP Apps, the Model Context Protocol (MCP) extension for server-delivered interactive interfaces, had two predecessors. SEP-1865, the proposal created on 2025-11-21 that defined the extension, credited the architecture of both with significantly informing its design.

**MCP-UI.** This community project showed that MCP apps built on UI resources were viable and valuable. SEP-1865 described it as a community playground for the UI spec and SDK. MCP-UI developed the bi-directional communication model along with three content types: HTML, external URL and remote DOM. Hosts and providers that adopted it included Postman, HuggingFace, Shopify, Goose and ElevenLabs.

**OpenAI's Apps SDK.** Launched in November 2025, the Apps SDK let developers build rich, interactive applications inside ChatGPT, with MCP as its backbone. SEP-1865 cited it as further validation of the demand for rich UI experiences in conversational AI interfaces.

Neither project was a formal standard, and SEP-1865 listed four consequences of having none:

- A server could not reliably expect UI support via MCP.
- Hosts, the applications that display the UI, might each implement slightly different behavior.
- Patterns for security and auditability were inconsistent.
- Developers had to maintain separate implementations or adapters for different hosts, for example one for MCP-UI and another for the Apps SDK.

The proposal also warned that the risk of fragmentation and interoperability problems grew as more hosts adopted UI capabilities. Its response was MCP Apps, which brought the approaches that MCP-UI and the Apps SDK had pioneered together into a single, open standard.